**Q: A colleague told me a FastMCP tool can ask the user for more input while it runs, even something like an API key. True?**

True, going by Anthropic's mcp-builder Python guide (anthropics/skills repository). It lists `ctx.elicit(prompt, input_type)` as the method on FastMCP's `Context` object that requests input from users. `Context` is the parameter FastMCP injects when a tool declares `ctx: Context`. The guide's example requests sensitive information when it is needed:

```python
@mcp.tool()
async def interactive_tool(resource_id: str, ctx: Context) -> str:
    api_key = await ctx.elicit(
        prompt="Please provide your API key:",
        input_type="password"
    )
    return await api_call(resource_id, api_key)
```

The tool awaits `ctx.elicit` with the prompt "Please provide your API key:" and `input_type="password"`, then passes the returned key to the API call.